**The file browser says my JPEG is 4.6 MB, so it's safely under Bedrock's 5 MB cap for Claude images, isn't it?**

Not necessarily. For the Messages API on Amazon Bedrock and Amazon Bedrock (bedrock-runtime), the 5 MB per-image limit applies to the base64-encoded image, not to the file as stored on disk. Encoding makes the data larger, so measure after encoding. In Python:

```python
import base64

with open("photo.jpg", "rb") as f:
    encoded = base64.b64encode(f.read())

print(len(encoded), "bytes after base64 encoding")
```

Compare that number with the 5 MB limit. If it's over, resize or crop the image, or compress it while checking that any text stays legible. Both Bedrock variants also have a lower total request size, which matters when you send several images together.